Roughly half the lines and no manual loop: that is what changes when the calendar agent in Anthropic's tool-use tutorial hands error wrapping, result formatting and conversation management to the SDK. A Claude agent with several tools, parallel calls and error handling then needs only tool functions and one call. The abstraction responsible is the tool runner, found in the beta namespace: `client.beta.messages.tool_runner()` in Python, `client.beta.messages.toolRunner()` in TypeScript, `client.Beta.Messages.NewToolRunner()` in Go. In this Python call, both tools are functions decorated with `@beta_tool`:

```python
final_message = client.beta.messages.tool_runner(
    model="claude-opus-5-6",
    max_tokens=1024,
    tools=[create_calendar_event, list_calendar_events],
    messages=messages,
).until_done()

for block in final_message.content:
    if block.type == "text":
        print(block.text)
```